**Claude Desktop install on Windows dies with `0x800B010A`. Cause?**

The device is missing a root certificate. This matters where Windows policy turns off automatic updates of root certificates. In that setup, every device that gets Claude Desktop on third-party (3P) must already have either **DigiCert Trusted Root G4** or **DigiCert Assured ID Root CA**, and one of the two is enough. The certificate belongs in the computer's store: **Trusted Root Certification Authorities** under Local Machine. A device holding neither certificate fails the installation with error `0x800B010A`, so confirm that one is present on each device before you roll out the app.